**Q: We already maintain allow and deny lists for MCP servers in managed settings. What controls how they cover the servers people add to the Claude Desktop app on their own?**

The managed setting `desktopMcpServersListScope` controls that. It chooses where your managed `allowedMcpServers` and `deniedMcpServers` lists apply to the MCP servers that users add to the desktop app. The two lists still define which servers are allowed and denied, and this key sets their scope for user-added servers. It requires Claude Desktop v6.28899.2 or later, so check users' app versions before relying on it. You can set it in your organization's managed settings file or push it remotely through the admin console.